**Changing one region's key or bucket without touching the rest**

Switching a data control on or off, or setting a different key or bucket for a region, does not require resending every setting of a user profile for Claude on Google Cloud's Agent Platform. Omitted controls and omitted regions keep their current state, so a request can name only what should change. The beta Claude API call that works this way is "Update Google-Managed Data Controls":

```
POST /v1/user_profiles/{user_profile_id}/providers/google/data_controls
```